**Context window sizes when chatting with Claude on a paid plan**

A context window is the amount of material, measured in tokens, that Claude can take in during a conversation. On the paid Claude plans (Pro, Max, Ultra, Team and Enterprise), its size depends on two things: the model, and whether that model is used in chat, in Claude Code or in Claude Cowork. Claude Opus 4.6 shows how much the product matters. It has 500K tokens in chat, up to 1M tokens in Claude Code and 200K tokens in Claude Cowork.

In chat, the models fall into three tiers.

The top tier offers 1M tokens. Seven models belong to it: Claude Fable 5.2, Claude Fable 5.1, Claude Opus 5.5, Claude Opus 5, Claude Sonnet 5.5, Claude Sonnet 5 and Claude Haiku 5.5.

The middle tier offers 500K tokens, half as much. Its five models are Claude Fable 5, Claude Opus 4.8, Claude Opus 4.7, Claude Opus 4.6 and Claude Sonnet 4.6.

Every other model has a 200K context window in chat on a paid plan. At that size Claude can ingest 200K+ tokens, which is about 500 pages of text or more.

A family name does not settle the tier, so the version number has to be read as well. Claude Fable 5 has 500K tokens in chat while Claude Fable 5.1 has 1M, and Claude Opus 4.8 has 500K while Claude Opus 5 has 1M. These chat figures should not be carried over to Claude Code or Claude Cowork, where the same model can have a different size.